**If Claude Tag pulls a number from our warehouse, do we only get a chart? I own the signups metric and I don't trust figures I can't trace.**

You get more than the picture. When someone asks Claude Tag for a metric in a thread and it is connected to your data warehouse, Claude runs the query and posts two artifacts into that thread: the chart and the query behind it. Because the query arrives alongside the chart, you, as the owner of the signups metric, can read exactly how the number was counted instead of taking it on faith.